A foreman's tablet for a landscaping crew pipes a helper agent's job notes into a plain text pane. The Python developer needs each new piece of text right away, followed by a trustworthy final copy, and has no use for intermediate objects.

On a Claude Managed Agents thread stream (beta, header `managed-agents-2026-04-01`) opened with `event_deltas=["agent.message"]`, every `event_delta` holds its fragment at `event.delta.content.text`. Printing with `end=""` joins the fragments on screen. The buffered `agent.message` arrives after the model request completes and is the authoritative record:

```python
for event in stream:
    match event.type:
        case "event_delta":
            print(event.delta.content.text, end="")
        case "agent.message":
            print()
            for block in event.content:
                if block.type == "text":
                    print(block.text, end="")
            print()
        case "session.thread_status_idle":
            break
```

Under load the server might shed deltas, leaving only a prefix of the text on screen. The buffered message still arrives complete, so the job record should use it.